One Python helper can serve every way of showing Claude an image, since the surrounding request stays identical whether the picture is embedded as base64, linked by URL or uploaded to the Files API. The helper below takes the `source` object as its argument, puts the image block ahead of the text block, and asks `claude-opus-5-6` for a description. Only base64 sources work on Claude Models on Google Cloud (Google managed) and Amazon Bedrock. The request itself is an ordinary `client.messages.create` call.

```python
import anthropic

client = anthropic.Anthropic()

def describe(source):
    return client.messages.create(
        model="claude-opus-5-6",
        max_tokens=1024,
        messages=[
            {
                "role": "user",
                "content": [
                    {"type": "image", "source": source},
                    {"type": "text", "text": "Describe this image."},
                ],
            }
        ],
    )
```